Long chats on a paid Claude plan with code execution enabled seldom end in a length limit error, and earlier parts of the conversation are not lost. The reason is that Claude manages long conversations automatically: as the chat nears its context limits, Claude summarizes earlier messages while the complete history stays preserved for reference. The error can still occur in rare cases, such as a very large first message.